Viktor has inherited an agent that compares supplier prices for a furniture workshop. While reading its web-fetching settings, he finds a null where he expected a value. His first guess is that null means everything from that source is blocked, and he is about to file a bug.

The guess is backwards. In the Claude Managed Agents beta API, the `BetaManagedAgentsWebFetchURLSources` object states which sources contribute URLs the web_fetch tool may fetch. A key that is null was not set, and it allows every URL from that source. The null therefore shows that nobody narrowed that source. A source that contributes no fetchable URLs is expressed explicitly instead:

```json
{"type": "none"}
```

If Viktor writes a script that summarizes the agent's settings, it should report a null key as unset and allowing all URLs from that source.